**Working with files on Pinata from Claude**

Someone who wants to upload, share and manage files on Pinata while working from Claude can use a plugin built for those three tasks. It appears among the plugins in the Claude marketplace on claude.com under the name Pinata. The developer credited on the page is Pinata, not Anthropic, though the marketplace marks the plugin as "Anthropic verified".